The `schedule` block in the daily-brief quickstart's `deployment.md` (anthropics/claude-quickstarts, built on Claude Managed Agents) sets when the agent runs. It has three fields. `type` is `cron`, `expression` is the cron string `"32 7 * * 1-5"`, which means weekdays at 07:32, and `timezone` is `America/New_York`, the zone that determines when the run fires.

```yaml
schedule:
  type: cron
  expression: "32 7 * * 1-5" # weekdays at 07:32
  timezone: America/New_York
```